`POST /v1/agents` comes first in every Claude Managed Agents flow. The call creates the agent object, which is where `model`, `system` and `tools` are set. Sessions then reference that pre-created agent by its ID, which makes agent creation a prerequisite. A session is allowed to override `model`, `system` or `tools`, but such an override applies to that one session only.

```
POST /v1/agents
```